Minutes before a meeting, a solutions architect is asked which storage buckets the company has registered with its Anthropic organization. She has a terminal open and an API key in the `ANTHROPIC_API_KEY` environment variable, and she doesn't want to write a program.

One curl command to the Claude API's beta List External Storage endpoint answers the question:

```bash
curl https://api.anthropic.com/v1/organizations/external_storage \
    -H 'anthropic-version: 2026-10-21' \
    -H 'anthropic-beta: efs-2026-10-01' \
    -H "Authorization: Bearer $ANTHROPIC_API_KEY"
```

This is a `GET` request to `api.anthropic.com` with three headers: the API version `2026-10-21`, the beta value `efs-2026-10-01`, and her key as a Bearer token in `Authorization`. With no query parameters she gets the default page of up to 20 entries, newest first. A non-null `next_page` tells her that more entries follow.